**Ticket: clean up the model dropdown in an internal prompt playground**

*Background.* The team's playground lets staff pick a Claude model and send prompts through the Claude API. Its dropdown still lists models from the Claude 1 and Claude Instant families, and it shows sliders for `temperature`, `top_p` and `top_k`. Claude Mythos Preview is due to be added to the list.

*Task 1: remove seven dead entries.* Delete `claude-instant-1.0`, `claude-instant-1.1`, `claude-instant-1.2`, `claude-1.0`, `claude-1.1`, `claude-1.2` and `claude-1.3`. All of them were retired on the same day, November 6, 2024, following a notice that Anthropic gave to developers using them on September 4, 2024. Requests to retired models fail, so none of these entries can produce a response.

*Task 2: repoint saved sessions.* Any saved session that names one of the seven IDs should move to `claude-haiku-4-5-20251001`. Anthropic recommends that one model for both families, so a single rule covers every case.

*Task 3: drop the sliders before adding Claude Mythos Preview.* The playground uses an API version older than `2026-10-21`, but that does not protect the new entry. With Claude Mythos Preview, as with Claude 4.7 and later models, a non-default `temperature`, `top_p` or `top_k` produces a 400 error on those older versions too.

*Task 4: add a hint beside the prompt box.* The hint should tell staff to describe the behavior they want in the prompt. Omitting the three parameters and relying on prompting is the recommended replacement.

*Done when:* no retired ID is selectable, saved sessions run on the replacement model, and outgoing requests carry none of the three parameters.